**My manager asked me to point our service at `claude-mythos-5-2`. We already use Claude Mythos 5.1. Anything to verify before I merge the change?**

Confirm first that your organization has access to Claude Mythos 5.2, and switch the model ID only after that. The model is available only to organizations verified through Anthropic's verification programs, such as the [Cyber Verification Program](https://support.claude.com/en/articles/14604842).

Claude Mythos 5.2 is the counterpart to Claude Fable 5.2 for those verified organizations, and the two models have the same capabilities. Once access is confirmed, the model name change in Python is:

```python
model = "claude-mythos-5-1"  # Before
model = "claude-mythos-5-2"  # After
```